An on-call workflow in which a pager alert launches an agent session, the agent looks into the incident and opens a pull request, and nothing merges until a human approves is demonstrated in the Claude Managed Agents cookbooks. Setting it up means connecting the alert webhook, giving the agent a Skill and custom tools, and afterward reviewing the whole run in the Console. The notebook for this is `sre_incident_responder.ipynb`.